# Parsing chat project analytics results

Code that reads per-project chat activity from the Claude API has two things to look for in a 200 response: the activity rows and a marker for whether more rows follow. The rows arrive in an array named `data`. The marker is an opaque cursor named `next_page`, which is null on the last page. These two keys make up the top level of the JSON object returned by Get Chat Project Usage, which Claude Enterprise organizations call with a `read:analytics` key.